**My understanding is that with the On-Call Kit, Claude can look at our feature flags but can't ramp one down itself. Is that right?**

That's right. In the `STACK.md` template of Anthropic's On-Call Kit (anthropics/oncall-kit), the `flags` capability is bound to your feature-flag tool on a read-only basis, the same as the other bindings. Flag data has a role in investigation: changes to flags count as timeline events for triage. When a ramp-down looks warranted, it is proposed as a plan, and humans carry it out. The template's Access posture section puts it this way: "ramp proposals are plans a human executes."